Use of Claude branding in a Claude Managed Agents (beta) integration is the partner's decision. The rules take effect when the product references Claude. From that point the allowed forms are "Claude Agent", "Claude" within a menu already labeled "Agents", and "{YourAgentName} Powered by Claude" for an existing agent name. Not allowed are "Claude Code", "Claude Code Agent", "Claude Cowork", "Claude Cowork Agent", Claude Code-branded ASCII art and visual elements that mimic Claude Code.